**Q: So managing who belongs to a Zoom Phone role goes through `role_member` scopes and not the plain `role` ones. Have I got that right?**

You have. Phone role membership has its own resource, `role_member`, in the granular OAuth scopes reference of the Zoom plugin in Anthropic's knowledge-work-plugins repository. Adding members to roles uses `phone:write:role_member`, listing members in a role uses `phone:read:role_member`, and deleting members in a role uses `phone:delete:role_member`. All three are listed with an `:admin` and a `:master` suffix, for instance `phone:write:role_member:admin` and `phone:write:role_member:master`. The listing scope has no `list_` prefix here, unlike `phone:read:list_roles`, which goes with List phone roles.